A compact version history of a Claude Managed Agents agent (beta) needs only two fields per entry, `version` and `created_at`, and JSON lines are a convenient format for a script to read. Anthropic's `ant` CLI can fetch an agent ID and then print such a history:

```sh
FIRST=$(ant beta:agents list --transform id -r --max-items 1)
ant beta:agents:versions list --agent-id "$FIRST" --transform '{version,created_at}' --format jsonl
```

Field selection comes from `--transform`, the line format from `--format jsonl`, and the data from `ant beta:agents:versions list`.